The WPF architecture in the Zoom plugin's Video SDK Windows guide, found in Anthropic's knowledge-work-plugins repository, has four layers. At the top is C# WPF (`MainWindow`), which works with BitmapSource and Dispatcher. Below it, the C# Interop layer (`ZoomSDKInterop`) performs the Bitmap→BitmapSource conversion. Third is the C++/CLI wrapper (`ZoomSDKManager`), which uses `gcroot<T^>` and does YUV→RGB conversion. The bottom layer is the native C++ SDK (`videosdk.dll`), which issues callbacks carrying `YUVRawDataI420` data.